**Troubleshooting: an approval prompt appears in bypass permissions mode (Claude Desktop Code session)**

*Symptom.* A user has put a Code session in Claude Desktop into bypass permissions mode and expects no interruptions. Claude then tries a shell command that reads a file outside the session's working directories, and the session asks for approval before running it.

*Cause.* Bypass permissions mode does not remove every prompt. Two settings together bring this one back:

- `blockReadsOutsideWorkingDirectories` is on. This key confines Claude's file tools and hides most files under the home folder outside the working directories from sandboxed shell commands.
- Claude Code's `sandbox.autoAllowBashIfSandboxed` is off.

Under that combination, a sandboxed command that reads outside the working directories can ask first, and bypass permissions mode does not override it. The behavior is expected and is not a fault in the session.

*What to check.* Look at the path in the command. If it lies outside the working directories, the prompt matches this case. Then confirm the values of both settings for the machine where the session runs.

*What changes it.* When `sandbox.autoAllowBashIfSandboxed` is `true`, most sandboxed commands run with no approval step, though not all of them. An administrator who plans to set it in Claude Code managed settings should first check how those settings interact with Claude Desktop, since they can replace the sandbox that Claude Desktop supplies.